Porting a project report URL to the SDK or the `ant` CLI is mostly a matter of moving text into parameters. For the Usage and Cost Analytics API (beta, `analytics-usage-cost-2026-08-24`), the IDs from a project filter go to `claude_project_ids`: Go uses `ClaudeProjectIDs`, C# `ClaudeProjectIds`, PHP `claudeProjectIDs`, Java `claudeProjectIds`, and the CLI the singular `--claude-project-id`. The text after `group_by[]=`, for example `claude_project_id`, goes unchanged to `group_by`, which C# and Go call `GroupBy`, Java and PHP call `groupBy`, and the CLI calls `--group-by`.